Delegation can look like a tool, so a developer building a team in Claude Managed Agents (beta) might try adding subagents to `tools[]`. That is the wrong place. The roster, meaning the list of agents a coordinating agent may delegate to, has its own top-level field beside `name`, `model`, `system` and `tools`, and it can be sent when the agent is created or updated. Up to 20 entries fit in the list, which sits at `subagents.predefined_agents`. The field holding it is `multiagent`, with the type `multiagent_20261001` everywhere except Amazon Bedrock, where only `coordinator` is taken.